# How to bring up the Claude Code Agent Proxy pod in the right order

This procedure covers the first start of Claude Code's self-hosted Agent Proxy, the service that self-hosted runners register through, on Kubernetes with runners in the same cluster. It assumes the example namespace `agent-proxy`, where the network limits go in before the key does.

1. **Apply the Service and Deployment.** Expect the pod to sit in `ContainerCreating` until the Secret that holds the Agent Proxy key exists. The Deployment mounts that Secret, `agent-proxy-key`, read-only at `/etc/agent-proxy-key`. A second read-only volume at `/etc/agent-proxy-tls` projects the `agent-proxy-ca` and `agent-proxy-tls` Secrets together. Both volumes use `defaultMode: 0440`.

2. **Restrict the network.** The example NetworkPolicy, `agent-proxy-network`, selects every pod in the namespace. It admits port 8443 traffic from pods labeled `app: claude-runner` in `claude-runners`, and port 8081 traffic from a monitoring namespace. Egress goes to `kube-dns` on port 53 (UDP and TCP) and to `0.0.0.0/0` and `::/0` minus the ranges you block. Pods started by your orchestrator's `spawn-runner` hook need that label too.

3. **Place the key.** In your own terminal, create the Secret without echoing the value. Don't use `kubectl apply` or `--from-literal` for it.

```bash
read -rs KEY && [ -n "$KEY" ] && printf '%s' "$KEY" | kubectl --context '<context>' -n 'agent-proxy' create secret generic 'agent-proxy-key' --from-file=agent-proxy-key=/dev/stdin; unset KEY
```

4. **Check the policy when the pod is ready.** The proxy's `doctor` check must pass its `API:` line inside the container. A runner pod must reach the Service on 8443, and a pod in another namespace must fail. From the proxy's container, connections to the Kubernetes API, to a host in each blocked range, and to any address of its own node must all fail.